**Q: I keep a single `current_phase` variable for each dynamic workflow run in Claude Managed Agents and clear it on the next phase end. It passes my tests. Is it sound?**

It matches today's behavior, where phases run one at a time, in list order, at most once each, and `phases` lists them all. The beta API doesn't promise any of that. Track a set of open phases per run, and close one by matching the `phase_started_id` on `workflow_run.phase_ended` to its start, never by position. Identify phases by `id`, since names aren't guaranteed unique. Your code should also cope with an empty `phases` list on `workflow_run.created`, several phases open at once, and a started phase that isn't in the list.